**How to Review a Zoom Meeting SDK iOS App Against the Zoom Plugin's Lifecycle Guide**

These review questions follow the iOS lifecycle workflow guide for the Zoom Meeting SDK, which belongs to the partner-built Zoom plugin for Claude in the anthropics/knowledge-work-plugins repository.

**Does the app begin with permissions?** The guide's opening step is app launch and permission strategy. Confirm that camera and microphone permissions are planned there. Share path preparation may be done at the same point, although it is optional. SDK initialization and auth callbacks come only after this step.

**Is the signature data sound?** Expired or mismatched signature data is one of the four failure domains that the guide lists.

**Do role and host token agree when starting a meeting?** A second failure domain is a mismatch between role and host token, and the guide locates it in the start flow.

**Are the needed events wired, and in the right place?** In-meeting event wiring comes after the join/start decision branch. It spans audio, video, chat, share and webinar events where needed, so check which of those the app requires.

**Is delegate registration finished in time?** The guide counts delegate registration that is incomplete before meeting transitions as another failure domain.

**Can the app recover from interruptions?** The remaining domain is app lifecycle interruption. According to the guide, a phone call, a change of audio route or a move to the background can each cause trouble. The core sequence reserves a step for background/foreground transitions and interruption recovery, so verify that the app handles all three cases there.